**Two `model` fields in one request: which is which?**

*A teammate's request has `model` at the top and again inside a tool called `advisor`. Is one redundant, or can I put any Claude model in either spot?*

They do different jobs. In the Claude API advisor tool (beta, header `anthropic-beta: advisor-tool-2026-03-01`), the top-level `model` is the executor, which generates most of the tokens. The `model` inside the tool definition is the advisor, which the executor consults for planning.

```json
{
  "model": "claude-haiku-4-5",
  "tools": [{"type": "advisor_20260301", "name": "advisor", "model": "claude-opus-4-8"}]
}
```

The two can't be mixed freely. The advisor must be at least as capable as the executor, only specific pairs are valid, and an invalid pair returns `400 invalid_request_error`. Swapping the two IDs in the fragment above fails, because a `claude-opus-4-8` executor doesn't accept `claude-haiku-4-5` as advisor.